A monitoring script at a bike-share operator raises an alert whenever Claude posts in Slack without being tagged, since every channel was set to answer on request. The alerts keep firing.

Those channels use the Claude Tag reply mode `mention_only` (**Only when @-mentioned** in claude.ai), stored through the Claude Tag API, a beta for Claude Enterprise organizations only:

```json
{"settings": {"reply_mode": {"type": "mention_only"}}}
```

In this mode Claude replies when a person @-mentions it, with two exceptions. First, Claude can reply with no mention inside a thread that it is already part of. Second, in a code channel, which is a channel started from another channel, it also replies to a person's messages with no mention.

The script should treat both cases as expected and stop alerting on them.